`registration_pending` is the `error_code` that accompanies an HTTP 503 from Create Plugin Version (`POST /v1/organizations/plugins/{plugin_id}/versions`) in the Claude Plugins API, which is offered to Claude Enterprise organizations only. It means that the version was stored but is not yet usable. A later version create on the same Plugin completes it. The code is found at `error.details.error_code` in the response body.